**Q: I log in to Claude through Google. If I use my Claude account to sign in to some other app, I assume it gets my Google password and can read my conversations?**

No on both counts. Approving a Sign in with Claude request (a beta feature) doesn't give the app your chats, projects, files, or memory. The credentials you use for Claude stay hidden too, whether that's a Google password or a login link.

There is one exception to understand. Signing in to an app is separate from connecting it to Claude, which lets Claude use the app. If you do both, Claude can send that app information from your chats.